**`ports` and when it accepts `null` in Claude Tag**

`ports` lists the port numbers that a Claude Tag domain entry (an allow or block rule in a Bundle) matches. Setting it to `null` makes a block entry match every port, but an allow entry's `ports` must be a list. The neighboring fields have no such restriction: sending `null` for `methods` or `path_patterns` matches every method or every path. These rules belong to the Claude Tag API, in beta for Claude Enterprise organizations.

```json
{
  "match": {"hosts": ["example.com"], "ports": null},
  "action": {"type": "block"}
}
```